# Worked example: handing off Microsoft 365 connector setup in a GCC High agency

Dana is an organization owner in Claude for Government and wants Claude Desktop to reach the agency's Microsoft 365 content. She has no administrator role in Microsoft Entra, so the setup splits between two people.

**Finding the right person.** Registering the application and approving its Microsoft Graph permissions tenant-wide requires a **Cloud Application Administrator**, **Application Administrator**, or **Global Administrator**. Luis is an Application Administrator, so Dana asks him.

**What Dana sends.** She gives Luis the registration steps and the permissions she plans to select under **Access** on the Config page. She is keeping the eight Default permissions that come pre-selected: `Mail.Read`, `Mail.Read.Shared`, `Calendars.Read`, `Calendars.Read.Shared`, `Files.Read.All`, `Sites.Read.All`, `Chat.Read`, and `OnlineMeetings.Read`.

**Where Luis works.** The tenant is GCC High, which, like DoD, uses the Azure Government cloud. He registers at `https://entra.microsoft.us`; `https://portal.azure.us` would also do. Had the tenant been standard GCC, it would be on the commercial Entra service, and he would have used `entra.microsoft.com` with **Azure cloud** left at **Commercial**.

**Approving the permissions.** Luis adds the eight as delegated permissions, together with `User.Read` and `offline_access`, and selects **Grant admin consent for {your tenant name}**. One approval covers every member of the Microsoft tenant. Without it, members would hit Entra error `AADSTS65001` at sign-in, or an individual consent prompt if the tenant lets members approve permissions themselves.

**What comes back.** Luis sends the **Application (client) ID** and **Directory (tenant) ID** from the application's **Overview** page and confirms the cloud. Dana enters the two IDs on the **Microsoft 365** card on the Config page and sets **Azure cloud** to **US Government GCC-High**.